A school district's technology coordinator keeps an inventory of what each add-on gives Claude. A math department has asked for one that deals with K-12 academic standards, and he needs the exact names of its tools for his records.

The add-on is Learning Commons, a plugin in the Claude marketplace for K-12 standards, skills, and learning progressions. It provides three tools:

```
find_learning_components_from_standard
find_standards_progression_from_standard
find_standard_statement
```

All three names begin with `find_`, and two of them end in `_from_standard`. The first name refers to learning components, the granular parts into which the plugin lets users break a standard. The second refers to progressions, which the plugin lets users trace. The third refers to a standard's statement. He copies the three identifiers into his inventory under Learning Commons, along with the listing's address, claude.com/marketplace/plugins/learning-commons-knowledge-graph.